# Worked example: planning a price-checking request with the Claude beta Messages API

A developer wants Claude to read a product page and save the listed price through a custom tool. The request goes to `POST /v1/messages` in Anthropic's beta Messages API, and it involves five decisions.

First comes thinking. Some pages are simple and others are confusing, so the developer prefers that Claude decide when and how much to think:

```json
{"type": "adaptive"}
```

The developer confirms that the chosen model accepts this `type`, since acceptance depends on the model. The alternative, `{"type": "enabled"}`, is manual extended thinking and needs a `budget_tokens` of 1,024 or more. In sizing `max_tokens`, the developer allows for thinking tokens, which count toward that limit.

Second, prices change, so cached content is unhelpful. The developer picks `BetaWebFetchTool20260309`, the web fetch version whose `use_cache` parameter is for bypassing cached content.

Third, the custom tool gets a long `description` explaining what it stores and how to call it. Anthropic's reference recommends as much detail as possible and says the model performs better with more information about a tool. The description also restates in natural language the important parts of the input JSON schema.

Fourth, `BetaToolChoice` offers a specific tool, any available tool, the model's own decision, or no tools at all. The task needs two tools at different moments, so the developer selects `BetaToolChoiceAuto`.

Last, the developer considers per-turn output settings, which `BetaSystemMessageOutputConfig` provides on a `role:"system"` input message. A `format` cannot go there, because it remains top-level only. Such a message may use an empty `{}` if it carries content, but one with neither content nor `output_config` fields is rejected.